Dariela runs a small online shop for handmade ceramics. She would like to ask questions about how people behave on her website in ordinary sentences, inside the AI assistant she already uses, and she wonders whether anything on the Claude marketplace is meant for that.

Zoho PageSense is listed there as an MCP connector, also called the Zoho PageSense MCP Server. According to its listing, it lets AI assistants analyze and optimize website experiences using natural language, and the listing describes the same ability as analyzing and optimizing website visitor behavior. That matches what Dariela is after, since her questions concern visitors and she wants to phrase them in plain words. The listing is at https://claude.com/marketplace/plugins/zohopagesense, and it carries an "Add to Claude" link that opens in a new tab.